**`GET /v1/environments/{id}/work` and other sandbox limits on Claude Platform on AWS**

`GET /v1/environments/{id}/work` is the work list endpoint for self-hosted sandboxes (beta), and Claude Platform on AWS does not support it, although the other work endpoints function there. Two more restrictions apply on that platform. Sessions on self-hosted environments cannot attach memory stores. Console environment keys don't work, so a worker authenticates either with IAM/SigV4 or with an AWS-Console API key plus `AnthropicSelfHostedEnvironmentAccess`.